`{"type": "ephemeral"}` with no `ttl` field gives a Claude prompt cache entry the default 5-minute TTL (time-to-live). That setting is strictly cheaper when requests sharing a prefix start less than 5 minutes apart, as in continuous traffic or agent loops whose turns generate in well under 5 minutes. Each request refreshes the entry, so it stays warm indefinitely. Switching to the 1-hour TTL there gains nothing and brings the doubled write price.

```json
"cache_control": {"type": "ephemeral"}
```